A credential created with only a name, hosts and a secret is broad. Claude, working from Slack, can send any HTTP method with it, and no path on the service is excluded. To narrow the paths that a Claude Tag Bundle credential covers, send path prefixes with the request to the Claude Tag API, which is a beta for Claude Enterprise organizations only. You can spot a credential that was made without them by its returned object, where `path_prefixes` is an empty list, `[]`.